**Why does my MCP App open inside the chat instead of full screen?**

*On Claude web, I click my app on the Artifacts page and it lands in a conversation. I wanted it to fill the screen.*

Look at your display modes. On the web, when a user opens your app from an entry point (the mark that lists it on the Artifacts page), Claude shows the view full screen only when the view supports `fullscreen`. A view is one rendered instance of your app's UI.

If your app declares `availableDisplayModes`, add `fullscreen` to it. A view that lacks `fullscreen` appears in the conversation, which matches what you're seeing.